**A 400 after uploading a Plugin version**

When a Claude Enterprise admin uploads a new Plugin version and gets HTTP 400, the next step is to read `error.details.error_code` in the body. For status 400, the Create Plugin Version endpoint (`POST /v1/organizations/plugins/{plugin_id}/versions`) has three specific codes: `unsupported_charset`, `cmek_key_disabled`, and `cmek_key_network_blocked`. The general HTTP errors that any method returns remain possible too. Only Claude Enterprise organizations without HIPAA readiness enabled can call the Plugins API; Claude Platform (Claude Console) organizations have no access to it.